`onMeetingStatusChanged` is the callback where raw data access begins in the Zoom Meeting SDK for Linux quick start, part of the Zoom plugin's `meeting-sdk/linux` skill (anthropics/knowledge-work-plugins). When the status reaches `MEETING_STATUS_INMEETING`, the bot fetches the recording controller. It calls `StartRawRecording()`, which enables raw data access, only if `CanStartRawRecording()` returns `SDKERR_SUCCESS`. Audio and video subscriptions follow that call.

```cpp
void onMeetingStatusChanged(MeetingStatus status, int iResult) {
    if (status == MEETING_STATUS_INMEETING) {
        auto* record_ctrl = meeting_service->GetMeetingRecordingController();
        if (record_ctrl->CanStartRawRecording() == SDKERR_SUCCESS) {
            record_ctrl->StartRawRecording();
            // Subscribe to audio and video here
        }
    }
}
```